# How to let sessions call EC2, Lambda, or ECS through the self-hosted Agent Proxy

On the self-hosted Agent Proxy for Claude Code, a secrets file entry with `identity: aws_credentials` lets sessions call AWS as the proxy's own identity, on the hosts in the entry's `allowed_hosts`. EC2, Lambda, and ECS manage VMs or deploy or run code, so prepare in this order before adding them.

**1. Rule out the accounts that hold the proxy.** Find every AWS account that has the proxy, its identity, its secrets, a runner, or the orchestrator of your self-hosted setup. The identity must have no ability to manage VMs, deploy code, or run code in any of them.

**2. Limit the identity's AWS permissions.** Put these limits in place first, and list the services only afterward. On Google Cloud, the same order applies to role limits and Compute Engine.

**3. Add only the hosts that sessions need.** Leave AWS CloudFormation out of `allowed_hosts`, and leave out identity services such as STS and IAM. Setting the block variable in the next step doesn't make them acceptable.

**4. Choose the block types.** `SELF_HOSTED_AGENT_PROXY_BLOCK_DANGEROUS_CLOUD_CALLS` adds best-effort blocks by type of call. Its `read-only` type limits AWS calls to certain S3 reads, so sessions that call other AWS services need it omitted. This value blocks the other four types:

```bash
SELF_HOSTED_AGENT_PROXY_BLOCK_DANGEROUS_CLOUD_CALLS=secrets,credentials,compute,storage
```

The `compute` type blocks EC2 and EBS calls, so drop it if sessions need EC2.

**5. Account for what stays open.** With `read-only` absent, some calls that deploy or run code remain unblocked, such as Lambda calls and most ECS calls. The permissions from steps 1 and 2 are the limit on those calls.